Claude Opus 4.8 was the recommended migration target for an older Opus model that Anthropic deprecated on April 14, 2026. Applications calling the older model on the Claude API had about two months before its scheduled retirement there on June 15, 2026. Developers could spot affected code by searching for the ID `claude-opus-4-20250514`, which identifies Claude Opus 4.